**Q: Never used batch processing anywhere before. With Claude, what are the moving parts I have to build?**

There are two steps. First, put your requests into the batch request format and submit them to the Claude API's batch endpoints. Second, poll for the results, which means your code checks back for them after submitting. So you need something that builds and submits the batch, plus a polling loop that collects the results. The endpoints, the request format and the polling procedure are all described at `https://platform.claude.com/docs/en/build-with-claude/batch-processing.md`. Copy the request format from that page exactly, and read the polling part before you write the loop.